**The structure of a `/pre-meeting` prep doc**

Claude for Financial Advisors is an Anthropic plugin of ready-to-run workflows for Claude Cowork. Its `/pre-meeting` skill builds the document an advisor reads before a client review. After an unnumbered Executive Summary and Data Note come eight numbered sections, always in this order:

1. Client Snapshot
2. Relationship Signals
3. Since We Last Met
4. Portfolio Review
5. Planning Opportunities
6. Proposed Agenda
7. Talking Points & Anticipated Questions
8. Action Items (draft — confirm in meeting)

The first three sections describe the household and the relationship. Client Snapshot gives the household, its AUM (assets under management), its tenure and its risk profile. If no connected system returned the tenure, the last review date or the risk profile, that row reads "— pending [connector]"; Claude is told never to infer a figure or a profile from the holdings. Relationship Signals gathers client concerns and sentiment, life events, upcoming personal dates such as birthdays, anniversaries and milestones, and proactive talking points, and every signal is cited to the system it came from.

Since We Last Met holds notable correspondence and the open action items from the previous meeting, each with its assignee and status. A status stays "unknown — pending CRM" unless the CRM's own task list confirms completion. Meeting notes that do not report completion are never grounds for marking an item done.

The last three sections shape the meeting itself. The agenda runs 30-45 minutes with time boxes, and there are 3-5 plain-English talking points on the portfolio or markets, followed by likely client questions with suggested framing. The action items are drafts to confirm with the client.